Two problems out of 20 took 43% of total spend in an Anthropic WideSearch run, while the ten cheapest together took only 10%. Costs pile up in the hardest tasks like this whether or not anything fails. A developer who wants frontier-level capability on that expensive tail, and lower rates on everything else, can use more than one Claude model, an approach the Claude Platform calls multimodel strategies.